**Q: We run a few plants. Please tell me I don't have to sit through the whole Claude for Manufacturing interview once for each of them.**

You don't. Group 6 of the plugin's onboarding interview asks, "Is this one plant, or several?" If there are several, the skill tells Claude to get their names and ask which site is the default for a run that doesn't name one. Groups 4, 5 and 7 (time configuration, vocabulary and report depth, and capability profile with machining data) are then asked per site, with inheritance offered so that you supply only what differs. The interview's sample wording is: "Brantford — same vocabulary and capability as Fairview, or different? I only need the differences."